The nda-review skill in Anthropic's commercial-legal plugin, from the claude-for-legal repository, states its own limits: "It does not negotiate. It sorts." Sorting here means placing an inbound NDA in GREEN, YELLOW or RED. Drafting an NDA is also outside its scope. If the outcome of a triage is "use our paper," the user is the one who pulls the company's form from the CLM or document system.